# Questions and answers: changing models and settings through Claude in a Cowork project

These answers hold where an organization deploys Claude Desktop with its own model provider and has turned on the project coordinator, which gives a Cowork project its own chat along with threads that do the work.

**What can I ask Claude to change from the project's chat?**
Two settings: the project's instructions, and the model that new threads start with.

**Does a new model affect threads that are already open?**
Open threads that follow that model switch along with it.

**Will I see a change before it is saved?**
Yes, unless Auto mode is on. Claude shows each change and saves it once you allow it.

**Can one thread use a different model?**
Ask Claude inside that thread to use another model for it.

**Why didn't Claude choose Claude Haiku 4.5 when I asked?**
Claude doesn't pick a model that Claude Desktop knows can't run Auto mode, and Claude Haiku 4.5 is one of them. While the chat or thread is in Auto mode, Claude also avoids any model that Claude Desktop can't recognize.

**How do I use such a model anyway?**
Select it yourself. Any model can be picked in the project's settings or in the thread.

**Claude stopped replying in the project's chat. What now?**
In the project's settings, choose **Advanced**, then **Restart** next to **Restart Claude**. A new conversation begins, and Claude sees which steps it had already taken, so it doesn't repeat them.